**Decision guide: how many slices should your eval have?**

When you hill-climb a Claude-powered app, you change it in rounds and score each round on a fixed eval, with an analyzer reading transcripts to suggest the next change. Choose the lightest data structure that still gives a number you can trust.

**Most evals: two slices.** Use train and test. The analyzer reads train transcripts each round. Test holds all other cases, gets scored in every round, and stays closed to the analyzer. Its score selects the best round and is the figure you report.

**Few cases, or a metric computed across cases: no split.** Pairwise ordering, ranking and similar metrics fragment when confined to a slice, and a small set has too little to divide. Score the entire set each round. Use reps, which are repeated runs of each prompt, to reduce noise. Give the analyzer a few targeted failure transcripts in place of a fixed slice. Since nothing is held out, mark the per-round scores in the report as directional. A gain that persists across reps is real signal, but the headline is for iterating on and should not be published.

**About 150 cases or more: three slices, optionally.** In the two-slice setup, test is used to choose the winning round. If you want a final number that round selection never touched, carve out a *validation* slice. Validation is scored every round and picks the winner, while test is held back until the end. The extra bookkeeping is not worth it for most evals.